`thread.update()` is the step to take before retrying when an automatic resume failed, or its stream was left, on a message thread (beta) in the Anthropic Python SDK and the call had started a container. Use it to set `container` to `None`, or to just `{"skills": [...]}` if it has skills. The thread keeps that call's container, along with the call's `system` and `tools` if the call created the thread.